**New to Managed Agents. A teammate says our cron-triggered sessions should use async tools. Where does that get set, and what could go wrong?**

It's a field on the scheduled deployment (Claude Managed Agents is in beta). Set `async_tools` to `{"type": "enabled"}` when you create or update the deployment, and the sessions it starts run with async tools. Java and PHP call the field `asyncTools`, while C# and Go use `AsyncTools`.

Two things deserve attention. First, async tools can add runtime and token costs to each run. Second, the agent's models have to support them. The API checks the models when you turn async tools on, and again if you change the agent while they are on. If any model lacks support, that request returns a 400 error.